Three kinds of outbound traffic from a Claude Managed Agents (beta) sandbox get authenticated without the sandbox holding a secret. A `git push`, `git pull` or GitHub REST call on an attached repository receives the `github_repository` resource's `authorization_token` from a git proxy. A request carrying an environment-variable placeholder has it swapped for the real value at egress, provided the target is one of the credential's allowed hosts. A call to an MCP tool gets its token from an Anthropic-side proxy that reads the vault, the credential store Anthropic manages.